`/init` is a Claude Code command that works in any project. Typing it makes Claude explore the codebase and draft a `CLAUDE.md`, the markdown instruction file read at the start of each session. The draft covers build commands, test commands, a structure overview and any conventions Claude detects. Review it, remove anything inaccurate, and commit it; the process takes about five minutes.